**`inode/directory` and XDG MIME types in MCP**

`inode/directory` is an example of an XDG MIME type, and Model Context Protocol (MCP) servers MAY use such types to identify `file://` resources. Under specification version 2026-07-28, their purpose is to represent non-regular files, such as directories, that have no standard MIME type otherwise. The `file://` scheme covers resources that behave like a filesystem, and a resource definition carries its type in the optional `mimeType` field. Because the keyword is MAY, applying an XDG type is left to the server's choice.

```json
{
  "uri": "file:///project/src",
  "name": "src",
  "mimeType": "inode/directory"
}
```